**When does a C# v13 beta class take a constructor argument?**

*I've seen one Managed Agents class built with a string in the parentheses and another with nothing at all. What's the rule?*

Count the required properties that remain once the one-value `Type` is gone. The Anthropic C# SDK v13, which uses Claude API version `2026-10-21`, has the constructor fill in a required `Type` that can hold only one value. A class left with exactly one required property gains a constructor that accepts it. A class left with none is built with empty parentheses.

```csharp
new BetaManagedAgentsTextBlock("Hello Claude!");   // one required property left
new BetaManagedAgentsAlwaysAllowPolicy();          // none left
```

The initializer form, `new BetaManagedAgentsTextBlock { Text = "Hello Claude!" }`, works as well.